**Q: What is Gumroad, exactly? I saw it listed among Anthropic's Claude customers and don't know the company.**

Gumroad is an e-commerce platform where digital creators sell digital products directly to their audience. Sahil Lavingia is its founder and CEO. Anthropic's customer case study on Gumroad describes it as a remote-first, cooperative company, and Lavingia singles out those two traits himself: "Gumroad's remote-first culture and cooperative business approach make it special." The case study says the company's success depended on empowering every team member to respond quickly to customer needs and to contribute to product development. Gumroad appears among Anthropic's customer stories because its staff, including the customer support team, used Claude to ship code.